**Why the session cookie is checked on every route**

Server-side Anthropic credentials that can read every session in a workspace make a browser cookie risky when its session ID is placed straight into an API path. Anthropic's road trip planner quickstart therefore treats that cookie as untrusted input on all routes. Three conditions must hold: the session resolves, it belongs to the planner agent listed in `claude-lock.json`, and it is still live. Pasting in an ID from another app results in a 403. The function enforcing this is `ownedSession()` in `src/lib/client.ts`.